The evaluation guide of the mcp-builder skill (in Anthropic's anthropics/skills repository) requires the answers in an MCP server evaluation to be stable, or stationary. Authors are told to look at old content, such as conversations that have ended, projects that have launched and questions that were answered, and to build questions on "closed" concepts that will always return the same answer. A question may name a fixed time window to insulate it from change. The guide's example concerns paper names: the question must be specific enough that the answer is not confused with papers published later.